**Q: Just give me a curl command for pulling one project tag key from the Claude API.**

This calls Get Project Tag Key:

```bash
curl https://api.anthropic.com/v1/organizations/apps/project_tag_keys/$PROJECT_TAG_KEY_ID \
    -H 'anthropic-version: 2026-10-21' \
    -H 'anthropic-beta: ce-project-tags-2026-10-09' \
    -H "Authorization: Bearer $ANTHROPIC_API_KEY"
```

Set `PROJECT_TAG_KEY_ID` to the tag key's ID, which starts with `tkey_`. The value in `ANTHROPIC_API_KEY`, sent as the Bearer token, must be an organization-level Admin API key with the `read:project_tags` scope. Keep the `anthropic-beta` line, because dropping it produces a `404`. The same status comes back for an organization without access to project tags, whose Admin API is in beta for eligible Claude Enterprise organizations.